**Q: Where do I see the rate limits for one particular workspace when I'm using the Anthropic Go SDK?**

Call `List` on the beta sub-service `client.Beta.Organization.Workspaces.RateLimits`. It takes a context, the workspace ID as a string and an `anthropic.BetaOrganizationWorkspaceRateLimitListParams` value, and it sends GET /v1/organizations/workspaces/{workspace_id}/rate_limits. The result is a `*pagination.PageCursor[anthropic.BetaWorkspaceRateLimit]`, a page of workspace rate limit objects.

```go
// query is an anthropic.BetaOrganizationWorkspaceRateLimitListParams value
page, err := client.Beta.Organization.Workspaces.RateLimits.List(ctx, workspaceID, query)
```

A similarly named method, `client.Beta.Organization.RateLimits.List`, is a different call: it takes no workspace ID and requests GET /v1/organizations/rate_limits.